**Q: If I run a research agent on Claude with zero context management, how big does the context actually get? Will it blow the limit?**

On a 1M-token window, a modest research task can fit. The Claude Cookbook's context engineering notebook (published March 20, 2026) ran a baseline research agent with no compaction, tool-result clearing or memory. It read eight documents through a `read_file` tool, recorded two notes, and finished in five turns. API usage reported 335,279 tokens of context at the final turn, which was also the peak.

Claude Sonnet 4.6 and Claude Opus 4.6 both provide a 1M-token context window, and the run stayed under that ceiling without hitting a hard limit. The growth came in big jumps: context went from 1,058 tokens at turn 1 to 166,043 at turn 2, after the first four reads.